An architecture firm's specification writer runs behind a gateway that drops any call lasting more than a minute. That limit never caused trouble, and the developer has scheduled a switch to Claude Fable 5 without looking at it.

It deserves attention first. Longer turns are one of the largest shifts that teams meet when they adopt Claude Fable 5. At higher effort settings (effort being the control that trades intelligence against latency and cost), one request on a hard task can run for many minutes. Autonomous runs can extend for hours.

Three things should be adjusted before migrating rather than after:

- Client timeouts, so that long requests are not cut off.
- Streaming.
- User-facing progress indicators, so that architects can tell that work is continuing.